**Q: I'm new to agent design. Does Tidio run everything through one Claude instance, or is there more going on?**

There is more than one. Tidio, the company behind the Claude-powered Lyro customer service agent, developed a system of agents, meaning different Claude instances that work together behind the scenes. Each takes a specialized job. Tidio CTO Marcin Gwizdała described it this way in Anthropic's customer story: "One agent rates the conversation, another summarizes it, creating a network of specialized AI processes." Rating and summarizing are the two roles that Gwizdała gave as examples of how the work is divided.